Subtitle files for feature films run to thousands of lines. A developer whose captioning tool has Claude correct timing typos built custom read and write functions, and opening one file fills the conversation with text.

The Claude API's text editor tool covers viewing and editing files, and its optional `max_characters` field caps the output of the `view` command. The basic declaration is:

```json
{"type": "text_editor_20250728", "name": "str_replace_based_edit_tool"}
```

With a cap, where the number is only an example:

```json
{"type": "text_editor_20250728", "name": "str_replace_based_edit_tool", "max_characters": 8000}
```

The tool is Anthropic-defined, so no `input_schema` is passed. Java exposes a typed `ToolTextEditor20250728` builder in `com.anthropic.models.messages`, and other statically typed SDKs follow the same naming pattern. The captioning tool's code still performs each file operation, and it must confine the model-supplied `path` to a fixed project root.